`replacesBuiltinTools` is a field of `managedMcpServers` entries, the MCP servers configured for a Claude Desktop deployment. Claude Desktop v18.19841.1 (2026-12-01) added it for third-party (3P) deployments so that web fetch can get every page through an organization's own MCP tool. The field belongs on a single server only: setting it on more than one entry turns web fetch off.